**Decision guide: does Rtl Chat Fixer fit your chats?**

Rtl Chat Fixer is a plugin in the Claude marketplace. Three questions show whether your situation matches what its listing describes.

**1. Is the chat in a right-to-left language?**
Right-to-left (RTL) languages are written from the right side of the line toward the left. The listing names four of them, Hebrew, Arabic, Persian (also called Farsi) and Urdu, and states that other RTL languages are covered as well.

**2. Where does the text look jumbled?**
The plugin is described as a fix for jumbled RTL text in two places: Cowork and Claude Desktop chat. A person reading scrambled Arabic replies in Claude Desktop chat, for example, has the problem that the plugin targets.

**3. Do the replies combine two writing directions?**
The plugin includes a skill called `rtl-chat`. By the listing's account, this skill keeps Claude's chat responses properly formatted for RTL text, especially when that text is mixed with English or other left-to-right (LTR) content. A Hebrew answer that contains English words is one such mixed-direction response.

**Reading the answers**
Someone who answers yes to the first question, sees jumbled text in Cowork or Claude Desktop chat, and receives replies that mix RTL with LTR content has the case that the listing emphasizes. The approach that the listing states is to teach Claude how to structure mixed-direction responses. The plugin's marketplace page carries an "Add to Claude" link.